A repeat sign-in with offline access updates an existing sign-in connection instead of replacing it. In the beta for signing in with Claude, for sign-ins that ask only for sign-in scopes, this connection is the lasting link between an app and a user's Claude account, and offline access is the approval that lets the app keep its access. The connection's ID stays the same and it takes on the new scopes, but the user's earlier tokens end. Store only the newest refresh token for that user.